**I exported `ANTHROPIC_API_KEY` and figured that would cover Claude on Microsoft Foundry from Go too. Are there other variables?**

Foundry has its own pair: `ANTHROPIC_FOUNDRY_API_KEY` and `ANTHROPIC_FOUNDRY_RESOURCE`. It also has its own package and constructor in the Anthropic Go SDK:

```go
import "github.com/anthropics/anthropic-sdk-go/v2/foundry"
```

Build the client with `foundry.NewClient(cfg)`, passing a `foundry.ClientConfig` value. Note that this constructor takes only the config, with no context argument. If you'd sooner configure in code than through the environment, set `APIKey` and `Resource` on that config. For Microsoft Entra ID, set `AzureADTokenProvider` in place of `APIKey`, still alongside `Resource`.